**Q: Does the `claude_meetings` row capture everything Claude Meetings uses in our organization?**

It doesn't. In the Claude API's beta endpoint `GET /v1/organizations/analytics/usage`, the product value `claude_meetings`, seen with `group_by[]=product`, covers work that Claude Meetings runs for the organization rather than for a user account.

Two portions land elsewhere. Some of that organization-level work is reported under `claude_code` instead, including work from before the organization's reports began to show `claude_meetings`. Other Claude Meetings usage, such as Claude using a member's connectors in a meeting, is reported as that member's own usage and not under `claude_meetings`. Treat the row as a partial view of Claude Meetings consumption.